Tomás does contract design work and belongs to two claude.ai organizations: his own studio's and a client's. He signed in to both Claude Code and the Claude in Chrome extension with the same email, yet every browser request ended in "Browser extension is not connected".

Matching accounts aren't enough for Claude Code's Chrome integration. For someone in more than one claude.ai organization, the extension must be signed in to the same organization as Claude Code. When the two differ, Claude's browser tools return that error even though the claude.ai account is identical.

Tomás can run `/status` in Claude Code and read the `Organization` row. If the extension uses the other organization, he logs out in its settings and logs back in choosing that one. Logging out loses the extension's saved shortcuts and scheduled tasks, so he should try other connection fixes first.